The separate-accounts requirement for linking in Anthropic's Verification Portal applies to companies that use Claude in both ways: internally and for customers. Internal use means assistants, coding help, or data analysis for you or your team. Customer use means a product or service that people outside your business use, even a free one or one whose end users can't prompt the model. Keep each use in its own cloud account.